**Our on-prem Kubernetes cluster isn't exposed to the internet. I assumed that rules out federated auth to the Claude API, since Anthropic has to fetch our signing keys. Is that so?**

It doesn't rule it out. With Workload Identity Federation (WIF), Anthropic needs your issuer's JWKS, the set of keys used to validate signatures on the cluster's service account tokens. You can meet that requirement in either of two ways:

1. Make the issuer's JWKS endpoint reachable from the public internet, over HTTPS on port 443.
2. Fetch the JWKS from inside the cluster and register it with Anthropic in `inline` mode.

The second option fits your cluster. Retrieve the keys with `kubectl get --raw /openid/v1/jwks` and paste them into the federation issuer's configuration. Many self-managed clusters are in the same position, with an issuer URL that the public internet cannot reach.